**Hard links in Cowork connected folders**

Hard links, which give one file more than one name, became restricted in Cowork with Claude Desktop v7.37095.0 (2026-11-24). Shell commands were changed to refuse new hard links in connected folders. `ln`, `cp -l` and `git clone --local` fail in those folders. `cp -a`, `rsync -H`, `tar x` and a `mv` into one of those folders report an error and bring only one name of each hard-linked file. The advice was to copy a file instead of linking it.